**We keep some funds in exchange accounts that show up in TRES. My understanding is that the DeBank validation skips those. Correct?**

Correct. The `tres-asset-balance-validation` skill in the TRES Finance plugin for Claude Code sorts wallets into four types and validates only one of them against DeBank. A wallet is validated when it meets all three EVM conditions: a `0x...` address, an EVM platform and `isExchange: false`. Exchange accounts, which have `isExchange: true`, are skipped. So are non-EVM wallets, such as those on Bitcoin, Tezos or Tron, and empty wallets that have no asset balances.